A hotel's concierge chat carries about 1,100 tokens of house information, and its developer pads the prompt with filler text to reach the length that prompt caching requires on Claude Opus 4.7. He also rewrites the instructions whenever a guest checks out and the bot should switch to departure help.

Claude Opus 4.8, released May 28, 2026, addressed both habits. Its minimum cacheable prompt length was 1,024 tokens, lower than on Claude Opus 4.7, so the unpadded 1,100 tokens clear the threshold. It also accepted mid-conversation system messages: `role: "system"` entries in the `messages` array, placed after a user turn and subject to placement rules. These preserved prompt cache hits when instructions changed during a long-running session, and they needed no beta header. The checkout instruction can go in as one of these messages while the earlier prompt stays untouched.